Claude for Manufacturing, Anthropic's plugin of skills for plant work, has the maintenance status of a reference implementation. It is not actively maintained or monitored, and it does not accept contributions. Issues and pull requests may not receive a response. Its README states that the project "is provided AS IS, without warranty."